**Classifier steering in the browser use tool and how to disable it**

Prompt injection classifiers run on the output of the Claude API's browser use tool (`browser_toolset_20260801`), looking for page content that tries to give Claude orders. On flagging a potential injection, they steer the model in use, for example `claude-opus-5-6`, to check whether the instruction really came from you before acting on it. The layer isn't ideal for every use case, and workflows without a human in the loop are one example. To opt out, contact support at https://support.claude.com/en/. Your own security precautions stay important even while the classifiers are on.